**Filling a web form, operating a desktop app**

Moving between webpages, reading them, and completing a form inside your own browser environment is work for the browser use tool. Viewing a desktop through screenshots and driving it with mouse and keyboard calls for the computer use tool. Plan on writing the execution code in both cases. Each action that Claude requests through the Claude API is run by your application and answered with a `tool_result`, since these are client tools whose schemas Anthropic publishes.